**Quick one: does an AWS Marketplace private offer follow us when we switch between Amazon Bedrock and Claude Platform on AWS?**

Not automatically. Neither AWS Marketplace private offers nor negotiated discounts transfer on their own between Amazon Bedrock and Claude Platform on AWS, the Anthropic-operated offering that bills through AWS Marketplace.

To get commercial terms on Claude Platform on AWS, work with your Anthropic account representative, who sets them up with you for that platform. If your cost estimate for a migration assumes the pricing that you negotiated for Bedrock, raise it with the representative before you move traffic, since those terms won't be applied to the new platform by default.